A consultant built a small script that inventories project label names for one client's Claude organization. She runs it unchanged for a second client, with that client's key, and it returns `404`. The URL and headers are identical to the run that worked.

The script calls List Project Tag Keys (`GET /v1/organizations/apps/project_tag_keys`), part of the Claude Admin API for project tags. That API is in beta for eligible Claude Enterprise organizations, and a request from an organization that doesn't have access to project tags returns `404`. The status therefore need not mean that the path is wrong.

This endpoint also returns `404` when the header `anthropic-beta: ce-project-tags-2026-10-09` is missing. Since her script sends that header in both runs, the thing to check is whether the second client's organization has access to project tags.